The Todoist plugin for Claude has five tools with tasks in their names: `add-tasks`, `complete-tasks`, `find-tasks`, `find-tasks-by-date` and `find-completed-tasks`. Three of the five start with `find-`, and the other two are named for adding and for completing tasks. They are part of the 24 tools shown on the plugin's Claude marketplace listing, which describes the plugin as "Search, complete, and manage your tasks in Todoist".